**Who writes the schema in C#, Go and Java?**

*We run services in all three languages, and I'm estimating the work of adding Claude tools to each. I assume every SDK generates the input schema from types?*

Two of the three do. The input schema is the JSON schema describing a tool's parameters, and the beta tool runner obtains it differently in each Claude SDK:

- **C#:** In the documented pattern you write it yourself, as the `InputSchema` of the `BetaTool` definition inside a `BetaRunnableTool`.
- **Go:** You declare a struct with `jsonschema:` tags, and the SDK reflects on that struct to generate the schema.
- **Java:** You annotate an input class with `@JsonClassDescription` and `@JsonPropertyDescription`, and the SDK derives the schema from the class.

Budget time for hand-written schemas in the C# service, and for tagging or annotating types in the other two.